**New to this. I found the `memver_` ID of the snapshot I care about in my agent's memory history. How do I read the whole text of that snapshot?**

Fetch that one version with GetMemoryVersion. In Claude Managed Agents (beta), a `memver_...` ID names a memory version, the immutable snapshot taken when a memory (a text document in a memory store) is created, modified or deleted. Put the ID in the `{version_id}` slot:

```
GET /v1/memory_stores/{memory_store_id}/memory_versions/{version_id}
anthropic-beta: agent-memory-2026-07-22
```

The response carries the same fields you saw from the list endpoint, plus the full `content`. A typical sequence is to call ListMemoryVersions to locate the snapshot, then GetMemoryVersion to read the document text it holds.